**Asserting that a line of text was drawn**

A build engineer, Fatima, has a Claude Code mod that shows a counter. She wants a test to confirm the count line appears, sometimes with an exact number and sometimes with any number at all.

The `find` method does both. It belongs to the handle that `$.ui.mount` returns after drawing through the mod's `ui.render` hook in a `claude-code/testing` test. `find({ key: 'more' })` matches by key, while `find({ type: 'Text', text: 'Count: 2' })` matches by type and text. It returns the first matching element as `{ type, props, children }`, or `undefined` when nothing matches. The `text` value accepts a string or a regular expression.

```typescript
// ui is the handle returned by await $.ui.mount(...)
expect(await ui.find({ type: 'Text', text: 'Count: 2' })).toBeDefined()
expect(await ui.find({ type: 'Text', text: /^Count: \d+$/ })).toBeDefined()
```

Because a miss gives `undefined`, `toBeDefined` fails the test when the line is absent.